Agentic code modernization, as Anthropic's Code Modernization Playbook defines it, covers more than moving a codebase from one programming language to another. The playbook says that it "transcends simple language migration" and describes it as a fundamental transformation of three activities: how organizations build their software systems, how they maintain those systems and how they evolve them.